**Controlling personal data use from inside claude.ai**

A person using claude.ai does not have to go to Anthropic's main website to manage how and when their personal data is shared or used, because claude.ai has its own route to this control. The user opens the overflow menu and follows Settings, then Help, to arrive at "Your privacy choices". Anthropic's necessary cookies remain non-refusable.